**Which folders does the Claude Agent SDK read custom command files from? Only the project's, or my home directory too?**

Both. Custom command files are flat Markdown files whose filenames become `/<name>` commands, and the SDK loads them from the same two scopes that it uses for skills:

- The project scope is `.claude/commands/`, the counterpart of `.claude/skills/`, whose skills are available only in the current project.
- The personal scope is `~/.claude/commands/`, the counterpart of `~/.claude/skills/`, whose skills are available across all your projects.

To see which commands your session picked up, read the `slash_commands` field of the `system/init` message. That list mixes built-in commands, bundled skills, your user-invocable skills and `.claude/commands/` files.